An unreachable research connector is reported in the Sources line of the reviewer note, and not as a separate banner. A research connector is a tool whose results supply citations in the conversation, and those citations carry tags such as `[CourtListener]`. The wording is "do not emit a standalone banner," with a pointer to `## Outputs` in the plugin CLAUDE.md. This rule governs intake summaries written by `/legal-clinic:client-intake`, a skill in the legal-clinic plugin of Anthropic's claude-for-legal repository.